A veteran machinist helping with a quote notices a pocket with no limits printed beside it. He offers the figure the shop usually holds and asks whether that can go into the estimate.

The geometry estimate contract of the claude-for-manufacturing plugin (anthropics/claude-plugins-official) does not accept it. Every feature row has a required `reading_basis`, one of `printed_callout`, `general_note`, `from_text` or `unreadable_flagged`, which is the same vocabulary the plugin's intake form uses.

If a general note on the drawing covers the pocket, applying that note's tolerance counts as reading, and the row cites the note with a basis of `general_note`. In the contract's words, "anything else is not a tolerance at all." When the drawing gives no tolerance and no general note applies, `tolerance` is null and the pocket goes on the `unreadables` list.